`_wo_version` arguments, such as `token_wo_version`, accompany each write-only argument in the Anthropic Terraform provider (in beta). A write-only value is sent to the API and never stored in state or plans. Terraform can't detect when such a value changes, and the API never returns secrets, so changing the companion argument is how you send a new value.

```hcl
# Inside anthropic_beta_vault_credential
token_wo         = var.token
token_wo_version = var.token_version
```

After rotating the secret, give `token_wo_version` a different value.